**Recorded fingerprints of old MCP tunnel CAs**

An old fingerprint from your records covers a certificate authority (CA) that a Claude Enterprise MCP tunnel's proxy may still use although the fingerprint command omits it. Add it to the in-use list in two cases. One: a CA replacement failed or is unfinished, or a CA was lost, and a proxy (added hosts included) might still serve the old server certificate. Two: an install that ever connected prints nothing, or a fingerprint an Owner can't find under **Certificates**. Without a record, revoke nothing and contact your Anthropic account team. Research preview tunnels need release 3.0.0 or later.